# Practice problems: async tools and compaction blocks

All four problems concern threshold compaction, the beta feature of the Claude Messages API (`compact-2026-01-12`) that writes a `compaction` block at a token trigger, combined with async tools, whose calls can report `status: "running"` before they finish.

**1.** A video export was running at the block and finished two turns later. May you now delete the messages before the block?

*No. The original messages stay even after the call ends. While the call is open, they let the API pair later `tool_result` blocks with it, summary or not; without them the request returns the `unexpected tool_use_id` error.*

**2.** A second block arrives with a summary while no call is running. What can you drop, and what else changes?

*All messages before this second block can go. If they include a `tool_addition` or `tool_removal` block, dropping them reverses its effect.*

**3.** Your code swaps the history for the block plus the last three messages. Nothing is running, but one of the three has a `tool_result` for an older call. Is the swap safe?

*It isn't. That result needs its original call, just as a call running at the block would. Check for both at each compaction, and in either case keep the list, append the response, and continue. Find the block by searching for it, not by reading `stop_reason`.*

**4.** On a message thread, the block has no summary and an export is running. Should you summarize the conversation yourself?

*No, because a thread begun from your summary doesn't contain the call, which leaves its later results with no call to answer. Resend the request or send the full conversation without `thread`. If `stop_reason` is `"refusal"`, choose the full conversation.*